The organizer of an online chess club hosts his own weekly Zoom sessions and wants a helper that greets members in chat, shows up by name, and controls a local recording. The Zoom plugin's RTMS example, in Anthropic's knowledge-work-plugins repository, points him away from an RTMS (Real-Time Media Streams) bot, which is invisible, read-only and unable to interact. It recommends a Meeting SDK bot, a visible participant suited to interactive bots, recording and moderation. The plugin gives four conditions for choosing it: you need to interact with the meeting through chat or reactions, you need local recording control, you want to be visible in the participant list, or you are processing your own meetings. The organizer meets all four. He should expect higher resource usage from the full SDK, and the bot needs retry logic because the owner must be present for it to join.